**Q: I recall that the patent license in the claude-code-playground contributor agreement ends for anyone who sues over the project's patents, even through a counterclaim. Is that right?**

Yes. Section 3 of the claude-code-playground Individual Contributor License Agreement v2.2, made with Anthropic, PBC, covers any entity that institutes patent litigation against the contributor or any other entity, including a cross-claim or counterclaim in a lawsuit. The suit must allege that the contribution, or the Work it was contributed to (a product that Anthropic, PBC owns or manages), constitutes direct or contributory patent infringement. Any patent licenses granted to that entity under the agreement for that contribution or Work then terminate as of the date the litigation is filed.